Month-end close calls for journal entries whose debits and credits are set out properly and whose supporting documentation comes with them. Claude Cowork has a skill that prepares entries of this kind, delivered through its Finance plugin, the package of close-week skills for finance and accounting work. The skill to run for this job is `/journal-entry`.